# Decision guide: what to include when reporting a Claude connector failure

You develop an MCP server that is used as a connector in Claude, and the diagnostic checklist did not reveal why it fails. The place to report it is the `anthropics/claude-ai-mcp` issue tracker on GitHub: https://github.com/anthropics/claude-ai-mcp/issues. The contents of the report depend on the stage at which the failure happened.

**Did connecting or signing in fail on claude.ai?**

In that case a reference ID exists. It begins with `ofid_` and appears in both the error message and the page URL:

```text
.../customize/connectors?step=start_error&flow_id=ofid_d32594c73257a651
```

Trigger the failure again, copy the `ofid_` value out of the error URL, and send three things:

- the reference ID
- your server URL
- what your server-side logs show during the attempt

Anthropic uses the ID to trace that exact failure on its own side. The ID is time-limited, so file the issue soon after the failure occurs.

**Is the connector connected and signed in, but a tool call fails?**

This is the case behind the message "Unexpected error while invoking tool", followed by the tool's name. A failed tool call is not a connection failure, and no `ofid_` ID is produced for it. Send these instead:

- the tool name
- the time of the failure, in UTC
- the connector URL

| Failure | Reference ID | Report contents |
|---|---|---|
| Connection or sign-in on claude.ai | Yes, `ofid_` | ID, server URL, server-side logs |
| Tool call | None | Tool name, UTC time, connector URL |